A bookkeeper for a tax-exempt community garden network is reconciling expenses and notices tax charged on the organization's Claude invoice. His workaround so far has been to log it as an unavoidable cost each month.

Organizations using Claude for nonprofits, the nonprofit-priced Team and Enterprise offering, can get a tax exemption. The bookkeeper submits the network's tax exemption certificate through Anthropic support. That submission has two results: the organization receives a refund, and the exemption is applied to its future invoices.

The destination matters here. Goodstack, Anthropic's partner, verifies nonprofit status for the discount, whereas the tax exemption certificate goes to Anthropic support. Once the exemption is applied, the bookkeeper can stop carrying the tax as a recurring expense on upcoming Claude invoices.